**I assumed Shopify brought in Claude purely to help its merchants. Was that the only problem it was solving?**

No, there were two. According to Anthropic's "The Enterprise AI Transformation Guide for Retail," the first challenge was on the merchant side: running an online business takes expertise in marketing, analytics, inventory management and customer engagement, and small merchants and first-time entrepreneurs often lack the resources for dedicated specialists. The guide says this creates barriers to a first sale and to ongoing growth. The second challenge was inside the company, where Shopify's internal teams needed faster ways to build tools without bottlenecking on engineering resources. Shopify's Claude deployment, as the guide describes it, addressed both.